A project manager at a consultancy writes to Claude, with the partner-built Zoom plugin installed: "Help us automate meeting follow-ups with Zoom." The request could mean fixed scripts or an AI agent that picks its own tools.

When a prompt matches both the API and MCP paths with similar confidence, the plugin's `zoom-general` skill tells Claude to ask one short clarifier before execution:

```
Do you want deterministic REST API automation, AI-agent MCP tooling, or a hybrid of both?
```

The reply settles the route. A REST answer goes to `zoom-rest-api`, an MCP answer goes to `zoom-mcp`, and a hybrid answer goes to `zoom-rest-api + zoom-mcp`. If the manager says she wants reliable scheduled steps along with an AI helper, that is the hybrid answer, and both skills apply.